**Seeing uncommitted changes in a pane from a plugin folder**

To watch a Claude Code session's uncommitted changes appear in a pane next to the transcript, use a git repository in which a file has been modified. Launch Claude Code with a plugin directory and then enter `/diff` inside that repository. The directory to point at is the one holding the `diff` mod, found at `mods/diff` in the anthropics/claude-code repository on GitHub:

```sh
claude --plugin-dir /path/to/diff
```

Here `/path/to/diff` stands for the location of that folder.